To tell which agent deployment a compliance activity is about, look for the value that begins with `depl_`, as in "depl_01HX...". Code that reads the Claude API's `GET /v1/compliance/activities` feed can count on finding it in all seven `platform_agent_deployment_*` activity types, because the field is a required string rather than an optional one. It is separate from the optional `id` field on the same activity object. The field that holds the deployment's identifier is named `deployment_id`.